**Q: As I remember it, you have to delete every version of a Skill before the Java SDK lets you delete the Skill itself. I've been treating that refusal as a safety net. Still true?**

No, that refusal went away in Anthropic Java SDK 2.59.0 (2026-08-27). In earlier versions, `client.beta().skills().delete(...)` refused while any version of the Skill existed. Release 2.59.0 changed the beta Skills service so that the same call deleted the Skill together with all of its versions. Code that counted on the call failing for a Skill with versions no longer has that guard, so check before deleting.

The return type changed in that release too: the method began returning `BetaDeletedSkill` where it had returned `SkillDeleteResponse`. Update any variable or method signature that names the old class.